Anthropic's commerce agents blueprint, which provides reference implementations of a shopping agent and a merchant agent on Claude, can be forked from the repository at github.com/anthropics/commerce-agents. An engineering deep-dive on how it was built is at claude.com/blog/the-anatomy-of-effective-commerce-agents. Demos for each vertical are at claude.com/solutions/commerce, which is also where a working session can be requested.